Dmitri administers Slack for a manufacturer with several workspaces, and he manages a Claude Tag channel with Terraform. Reading the schema for the channel's instructions and model, he wants to find where the channel's Slack IDs under a different workspace are kept.

They sit in the `slack_grid_channel` block. In the public beta Anthropic Terraform provider, the `anthropic_beta_claude_tag_slack_channel` resource covers a Slack channel set up for Claude Tag. Both `sources.instructions` and `sources.model` include `slack_grid_channel`, and it contains a single nested attribute called `slack`. The documentation describes it as "Slack's own identifiers for the channel under that other workspace."

Because `slack` is read-only, Dmitri reads it and does not write it. He goes one level deeper than in the `slack_channel` block, using `sources.instructions.slack_grid_channel.slack` or `sources.model.slack_grid_channel.slack`.